Onboarding notes for a knitting-pattern generator describe every option the code passes to Claude, in a fixed template that includes a "data handling" line. A developer has just added the option that makes patterns stream out more quickly and needs to fill in that line.

The option is fast mode, enabled with `speed: "fast"` for up to 2.5x higher output tokens per second at premium pricing. Its data handling entry has three parts:

- **HIPAA:** eligible.
- **Zero data retention (ZDR):** eligible, with restrictions that apply to Covered Models.
- **Applicable endpoint:** `/v1/messages` with `speed: "fast"`, the only endpoint listed.

The note should keep the Covered Models qualifier beside the ZDR status, and it should name the endpoint, because these statuses are listed for that Messages API call. It can add that ZDR applies regardless of the speed setting.